An account executive receives an automated suggestion to invite a senior engineer to a session meant for office staff, and tells marketing it makes no sense. Something similar happened with Adam Ward's Claude Code sales digest at Anthropic: a seller flagged an engineering VP recommended for a workshop aimed at knowledge workers. The prompt was changed so that contact titles are checked against an event's intended audience, and mismatches are dropped without comment. Ward's August 24, 2026 article names two other content rules. An industry gate keeps retail accounts off finance dinner invitations. Brand-new sellers who don't have accounts yet get a short welcome note instead of a blank message. These were among nine content rules the prompt held by the end of the first week, each traced to seller or manager feedback.